A plant may run a system that Anthropic's Claude for Manufacturing plugin does not recognise at all. Claude is then instructed to take the name as given, record it and work from exports, without pushing the user toward Microsoft 365, Oracle NetSuite, Infor M3 or Autodesk Fusion, the four supported connectors. Every named system outside those four, known or not, gets a row with the columns System, What exists, Route and Next step. That table is the connector options table from Step 12 of the `onboarding` skill.